`client.Beta.Sessions.Events.Send` delivers events from a C# program to a Claude Managed Agents session (a beta API). It takes the session ID and a parameter object whose `Events` list holds `BetaManagedAgentsEventParams` values, a type in the namespace `Anthropic.Models.Beta.Sessions.Events`. One kind of event is the user message, which carries its text in content blocks:

```csharp
using Anthropic.Models.Beta.Sessions.Events;

BetaManagedAgentsEventParams e = new BetaManagedAgentsUserMessageEventParams
{
    Content = [new BetaManagedAgentsTextBlock { Text = "Write a script that prints the first 20 primes" }],
};
await client.Beta.Sessions.Events.Send(session.ID, new() { Events = [e] });
```